The move of Anthropic's developer offerings to the Claude brand, made on September 16, 2025, left the developer interfaces as they were. Naming and URLs were updated across the platform and its documentation. API endpoints, headers, environment variables, and SDKs remained the same, so integrations that already existed continued to work without any changes.